A property-management inbox assistant drafts replies to tenants. Nearly all messages concern parking permits or bin collection, and a few involve tangled lease-renewal dates. The developer sees reasoning costs on messages that hardly need any and wants a dial to turn down.

On the Claude API, that dial is the effort level. It influences thinking, the reasoning Claude does before answering, in two ways: at a lower level Claude thinks less often, and it thinks for less time when it does. Since thinking tokens are billed as output tokens, both effects reduce spend.

The risk falls on the hard messages, because difficult tasks can lose quality at lower effort. The developer should run a sample of real tenant emails, with the lease-date cases included, at several levels and compare the drafts and `usage.output_tokens_details.thinking_tokens` before choosing one.